Opening a website, reading a page or completing a form on someone's behalf could interrupt that person's own browsing. Anthropic avoids this by giving Claude a separate browser that appears in a side panel, apart from the person's own browser, tabs and logins, with nothing to install. The person carries on working while Claude handles the web steps. The feature is the built-in browser of Claude Cowork.